When an AI-drafted email reply comes out too formal or too long for the person sending it, that person can say so and keep the correction for later drafts. Anthropic introduced this ability to give and save writing-style feedback in its December 16, 2026 update. It belongs to the Outlook add-in that already helps people work through unread messages and write replies, Claude for Outlook.